Overwrite protection is a safeguard in Claude for Excel, the Excel add-in available on Pro, Max, Team, and Enterprise plans. With it, Claude warns the user before overwriting existing data in a workbook. Its purpose is to avoid accidental data loss, and the add-in provides the protection on the user's behalf.